Two supports on one math problem are allowed only when they do different cognitive work. Claude selects a primary scaffold before anything else, then checks whether a second one adds a genuinely different mode. A second scaffold that duplicates the thinking already handled by the primary is removed. This selection order accompanies the scaffold density cap, a limit of 1–2 embedded scaffolds per problem, under rule R4 in the math reference of Anthropic's `k12-lesson-differentiation` skill.